# The life of a browser driver, from constructor to close

A driver for the beta browser toolset (Anthropic Python and TypeScript SDKs) is the object that operates the browser for Claude. In a loop written without the tool runner, it passes through four stages.

**1. Definition.** `MyBrowser`, the advanced example driver, subclasses `BetaAbstractBrowserToolset20260801` and supplies three members (browser actions): `navigate`, `screenshot` and `left_click`. It adds `_browser_state` (TypeScript: `browserState`), the state report required of all drivers. Its `backend` argument represents code you write around a library such as Playwright, and the URL policy shown with it is illustrative.

**2. Construction.** The URL policy, a check the SDK applies to `navigate`, is handed to the constructor: `url_policy=url_policy` in Python, `{ urlPolicy }` in TypeScript.

**3. Use.** Calls are answered in order. TypeScript awaits each one with `const result = await browser.toolResult(call)` and treats `result.is_error === true` as a failure. Python writes `browser.tool_result(call)` with no `await`. The example loop keeps going until Claude's response has no `tool_use` block for this toolset, or until `MAX_TURNS = 10` requests have been made.

**4. Closing.** Both exits must release the driver, so the cleanup wraps the whole loop:

```python
with MyBrowser(backend, url_policy=url_policy) as browser:
    ...  # request-and-answer loop
```

```typescript
const browser = new MyBrowser(backend, { urlPolicy });
try {
  // request-and-answer loop
} finally {
  await browser.close();
}
```

This structure also covers an abnormal exit. `tool_result` (TypeScript: `toolResult`) does not catch `ToolsetUsageError`, so that error reaches your loop, and the `with` block or `finally` clause still closes the driver. A call made after `close` raises `ToolsetUsageError` too.